An open-source package registry already runs a client that checks Merkle-tree logs by downloading blocks of hashes. Its maintainer points the client at the log of his organization's access records without adding any authentication.

The approach suits the Access Transparency transparency log on Claude Platform (beta). Hash tiles, the static and cacheable blocks of hashes defined by C2SP tlog-tiles, are the log's primary interface, and the proof endpoints are only a convenience. A tlog-tiles client can compute inclusion proofs (an event is in the log) and consistency proofs (the log only grew) itself, provided it supports ECDSA note keys.

The missing piece is a thin wrapper around the generic client. It sends the `x-api-key` and `anthropic-version` headers on requests. With a parent-organization key, it also adds the `organization_id` parameter.